"Is it doing anything?" is the complaint that a legal research product keeps getting. Its assistant, built on Claude Opus 5.5, starts a case-archive search that takes six minutes, and the developer has patched over the silence with a canned "please hold" banner.

Making the search an async tool call on the Messages API lets Claude fill that time itself. The app answers the search call with a `tool_result` block carrying `status: "running"`. While the search runs, Claude Opus 5.5 can do three things: call the app's other tools, such as a quick citation checker; tell the lawyer what's happening; and answer the lawyer's next message. The search results follow later in another `tool_result` block. Async tools are stable on the Messages API for select models.